An emailed sign-in link can leave a user's browser logged in to an account that isn't theirs. If your app then attaches their Claude identity to it, every subsequent sign-in goes to that wrong account. To guard against this, the user should see the verified email address of the account being linked, on a form that other sites can't place in a frame. The form submits by `POST`, not through a plain link, and carries a session-tied CSRF (cross-site request forgery) token. The Sign in with Claude beta prescribes this form for logged-in users who add Claude as a login method.